**Who sends the invoice and who handles access control if I use Claude through a cloud provider instead of Anthropic's own API?**

Through AWS, Google Cloud or Microsoft Azure, Claude access is integrated with that provider's billing and IAM (identity and access management), and you authenticate with the platform's own credentials.

With the first-party Claude API, billing and support come from Anthropic, and you have direct access to the latest models and features.

Don't treat the cloud platforms as interchangeable on features. What is offered, and when it arrives, differs from one platform to the next, so read the page for the specific platform before committing to a feature in your design.